A Claude Code plugin can stay pending after installation when reloading plugins would invalidate the prompt cache. Normally, a summary reading `Run /reload-plugins to apply.` leads Claude Code to do the reload automatically, but in this case it shows a warning and holds off. If you accept paying for a single uncached request in order to use the plugin now, the command that overrides the hold is `/reload-plugins --force`.